**On the Advanced MyCase plan, I assume I can bundle several updates into one request to Claude. True?**

Yes, and the Claude marketplace listing for the 8am MyCase plugin shows such a request among its Advanced plan examples, using sample names: "Move the Smith case to Discovery, add the March 3 hearing at 9am to the calendar, and create a task for Sarah to prepare exhibits by Friday." That single prompt changes the case's stage, adds a calendar event and creates a task for a staff member. The listing's other Advanced example is a simple time entry: "Log 1.5 hours on the Johnson case today for drafting the motion to compel." Both write to MyCase, 8am's legal practice management software, which is an Advanced plan ability.